A junior advisor is preparing for a client meeting and sees an account labeled with the family's trust name. She wonders whether she can simply write down that the trust owns it. The estate-and-tax-brief skill in Anthropic's Claude for Financial Advisors plugin rules that shortcut out. Its Step 4, "The Accounts — What They Actually Show", pulls a household's actual titling (how each account is registered) and its beneficiary data from the custodian, portfolio and alts platforms. An account's actual titling or beneficiary is whatever a system returned or the advisor supplied. The skill forbids inferring it from the account type, the account's name, the estate plan's intent, or another account. A trust name in a label therefore settles nothing; the value in the brief has to come from a system's record or from the advisor herself.